For a neighborhood events digest running on Managed Agents, the developer's to-do list has three items: build a page downloader, confine it to the calendar folder of the city's website, and cap how many pages it opens.

The first item can be crossed off. Web fetch, the tool that retrieves webpages and PDFs for Claude, is part of the Managed Agents agent toolset and is on by default once that toolset is added.

The second item is only partly possible. Domain lists go on the toolset's `web_fetch` entry, but they take no paths, so the list can name the city's domain and not one folder of it.

The third has no matching web fetch setting, because `max_uses` is not available in Managed Agents, and neither are `citations` or `cache_control`. The entry does accept `max_content_tokens`, which protects against fetching large content that would consume excessive tokens.